**Design note: what an MCP client sends to the browser and what it accepts back**

This note covers the user authorization step of OAuth in the Model Context Protocol (MCP), version 2026-07-28, for clients of HTTP-based servers. The step has an outbound half and an inbound half, and the client keeps values from the first to check the second.

*Outbound.* The client needs a client ID that the authorization server accepts. It opens a browser at the `authorization_endpoint` with a PKCE `code_challenge` and the `resource` parameter from RFC 8707, whose value is the MCP server's URL. A typical request also has `response_type=code`, `client_id`, `redirect_uri`, `scope`, `code_challenge_method=S256` and `state`. Before the browser opens, the client must have recorded the `issuer` from the authorization server metadata it validated.

*Inbound.* When the user has logged in and consented, the authorization server redirects to the client with a `code` and the `state`. An authorization server that supports RFC 9207 adds `iss`. The client applies these rules before exchanging the code:

| Condition | Client behavior |
| - | - |
| `iss` is returned | Must validate it against the recorded issuer, normalizing neither value |
| `iss` is left out although the server advertises support for it | Must reject the response |
| `state` is missing or differs from the value sent | Should discard the response |

An authorization server's metadata advertises `iss` support like this:

```json
{
  "issuer": "https://auth.your-server.com",
  "authorization_response_iss_parameter_supported": true
}
```

Only those two fields of the metadata are shown.

*Errors.* The redirect handler runs the `iss` check on error responses as well as successful ones. If an error response fails the check, the client must not act on the error, and it must not display it.